**Q: I'm refactoring claude-code-action and assumed the `base-action/` folder is internal code I can reshape freely. Am I wrong?**

You are. Besides being used inside anthropics/claude-code-action, `base-action/` is published on its own as `@anthropic-ai/claude-code-base-action`. For that reason the repository's CLAUDE.md tells contributors: "Don't break its public API."

There is also a configuration detail to know before changing it. The code in `base-action/` does not read action inputs directly. It gets its config from environment variables whose names start with the prefix `INPUT_`, and `action.yml` is the file that sets those variables. When tracing how a setting reaches `base-action/`, look at the `INPUT_` variables in `action.yml`.